A smart-building dashboard has two families of functions. One follows strict naming, such as `get_floor_data` and `get_sensor_data`. The other came from vendors and is best identified by descriptive text. The developer wants Claude to look functions up as needed and is deciding how those lookups should be phrased.

The tool search tool on the Claude API, which loads tool definitions on demand, comes in two variants. With Regex, Claude constructs regex patterns to search for tools; a pattern like `get_.*_data` matches the consistently named family. With BM25, Claude searches using natural language queries. The developer chooses a variant through the entry placed in `tools`:

```json
{"type": "tool_search_tool_regex_20251119", "name": "tool_search_tool_regex"}
```

```json
{"type": "tool_search_tool_bm25_20251119", "name": "tool_search_tool_bm25"}
```

In both variants Claude writes the search itself. Regex and BM25 are each available on Claude 4.5 and later models.